Stepping down, the move that follows a pass in the model × effort cost walk, sends the eval-driven search to the next lower Claude model tier. It is not a check on the pass that preceded it. If the lower tier misses the quality floor (the required eval score), that result says nothing about whether the tier above truly cleared it. A false pass, meaning a lucky score recorded as a pass, therefore goes undetected by the step down.